Overthinking can appear when Claude Opus 4.7 handles certain structured-output jobs, or work that depends little on intelligence, at its highest token-spending setting. That same setting adds significant cost on most workloads while improving quality by a relatively small amount. The setting in question is `max` effort, chosen through `output_config.effort` in the Messages API. Because of these two effects, developers using Claude Opus 4.7 should keep `max` for frontier problems and choose a lower effort level for everything else.